**If my action handler throws in the email-agent demo, does the exception bubble up to the caller?**

It doesn't. `ActionsManager.executeAction()`, the TypeScript method that runs actions in the Actions Specification (v2) of the email-agent demo (anthropics/claude-agent-sdk-demos), catches the handler's error instead of rethrowing it and turns it into a failed result:

```typescript
} catch (err) {
  error = err.message;
  result = {
    success: false,
    message: `Action failed: ${error}`
  };
  context.log(`Action failed: ${error}`, "error");
}
```

Check `success` on the returned `ActionResult` to detect the failure. The message also goes to `context.log` with the `"error"` argument, and the failed run is still appended to the execution log file, with the error message in its `error` field.